# Code review: a `.claude/launch.json` change for Claude Desktop previews

A teammate edited the preview server file used by the Code tab of Claude Desktop. The goals were to switch from `npm run dev` to `yarn dev` and to stop Claude from verifying every edit automatically.

```json
{
  "version": "0.0.1",
  "configurations": [
    {
      // switched to yarn
      "name": "my-app",
      "runtimeExecutable": "yarn",
      "args": ["dev"],
      "cwd": "${workspaceFolder}",
      "env": { "NODE_ENV": "development", "API_TOKEN": "abc123" },
      "autoVerify": false
    }
  ]
}
```

**Fine as is.** This is the right file for changing the start command or the port, and the comment is valid because the format is JSON with comments. The `cwd` line is correct but optional: `${workspaceFolder}` refers to the project root, which is already the default working directory.

**Fix `args`.** That array is passed to `program`, a script run with `node`, and applies only when `program` is set. Arguments for `runtimeExecutable` belong in `runtimeArgs`.

**Remove `API_TOKEN`.** The `env` object holds key-value environment variables, but the file is committed to the repository, so secrets must stay out of it.

**Move `autoVerify`.** It is a per-project setting that sits at the top level. Turning off **Auto-verify changes** in the Browser pane's **⋯** menu, or under **More settings** in that menu, is the alternative. Preview tools remain available, and Claude can still verify on request.

```json
{
  "version": "0.0.1",
  "autoVerify": false,
  "configurations": [
    {
      "name": "my-app",
      "runtimeExecutable": "yarn",
      "runtimeArgs": ["dev"],
      "env": { "NODE_ENV": "development" }
    }
  ]
}
```